**Q: IT admin here. Does everyone need to sign in with a Claude account to use Claude for Microsoft 365? I figured that was the only route.**

It is one of two routes. Users of Claude for Microsoft 365 can sign in with a Claude account, or they can connect through their existing cloud provider. The cloud route accepts credentials from three platforms: Microsoft Foundry, Amazon Bedrock, and Gemini Enterprise Agent Platform. Anthropic confirms that the product is available on all three. On the security side, Anthropic says that Claude for Microsoft 365 works within an organization's existing compliance framework.